# Troubleshooting: the AskUserQuestion previews demo seems to have stopped

**Symptom.** After you click **Run** in the AskUserQuestion HTML previews demo, a TypeScript sample for the Claude Agent SDK, the run does not appear to advance.

**Read the terminal first.** The demo's server logs every stream event, so the terminal in which it runs shows how far the flow has gone. Two of the lines you can see are:

```
[stream] system/init
block: tool_use (AskUserQuestion)
```

**No stream events appear.** The round trip opens with two steps: the browser sends the prompt over a WebSocket, and the server then calls the SDK's `query()` function and starts streaming. Check those two steps.

**Events appear, but no cards are visible yet.** Each preview is a full HTML fragment, so generating them can take a moment. The status line in the browser shows progress.

**Cards are visible and the run is paused.** This pause is by design. The server's `canUseTool` callback has forwarded the `AskUserQuestion` call to the browser and is awaiting a promise whose resolver is stored in a `Map`. The user releases it by clicking a card or by typing a free-text answer in the input below the cards. The browser then sends the label to the server, the promise resolves and the SDK carries on.

**Runs sit paused because nobody notices the question.** If the flow runs asynchronously and the user isn't watching the tab, add a `PermissionRequest` hook. Each time `canUseTool` is about to block, the hook can alert the person by email, push notification or Slack message.